One agent may serve many sessions, and occasionally a single session needs a different model than the rest. Claude Managed Agents keeps `model`, `system` and `tools` on the agent object, so the default for every session is whatever the agent defines. A session can swap in its own values without changing what the other sessions use, since the override is scoped to the session that makes it. In the Anthropic PHP SDK this happens through the `agent` argument of `$client->beta->sessions->create`, using the form named `agent_with_overrides`.